# Design note: adopting PR Steward's defaults in a repository

**Context.** Our team has PR Steward, the Claude Code agent that works on GitHub pull requests, turned on in this repository. Before writing any instructions, we reviewed the defaults it starts from for failing checks, review comments and the base branch. They are written as instructions to Claude, so we treat them as statements of what PR Steward aims to do.

**Base branch.** The base branch is the one a pull request targets. When it conflicts with the author's branch, PR Steward merges the base branch in. It can also do that merge when the author's branch is merely behind. Authors should expect either case.

**Lockfiles and generated files.** PR Steward regenerates them.

**Review requests.** The default depends on size. A small request, such as a rename or an extra test, gets a pushed change and a resolved thread. A large or design-level request gets only a reply, with no push and the thread left open, unless the reviewer states which change to make. Reviewers who want action on a bigger point should name the change.

**Choice of approach.** Where several fixes are possible, PR Steward decides for itself and doesn't ask the author to choose.

**Decision.** We keep the defaults for now. If one of them conflicts with a team convention, we will save instructions in this file:

```text
.claude/skills/steward/SKILL.md
```

That file can change most of the defaults, and it affects everyone's pull requests in the repository, so the whole team reviews edits to it.